**When confirming a custom tool's call in Managed Agents, I should send `custom_tool_use_id`, right? It's a custom tool, after all.**

Use `tool_use_id` for the confirmation. In Claude Managed Agents (beta header `managed-agents-2026-04-01`), the name of the ID field follows the reply event you are sending:

- `user.tool_confirmation`, which allows or denies a paused call, takes `tool_use_id`, even when the paused event is `agent.custom_tool_use`.
- `user.custom_tool_result`, which returns the output of a tool your client ran, takes `custom_tool_use_id`.

The two event objects, as placed in the `events` array you POST to `/v1/sessions/$SESSION_ID/events`, look like this:

```json
{"type": "user.tool_confirmation", "tool_use_id": "sevt_abc123", "result": "allow"}
```

```json
{"type": "user.custom_tool_result", "custom_tool_use_id": "sevt_abc123", "content": [{"type": "text", "text": "No linting errors found."}]}
```